**Design note: few-shot examples in a Claude API prompt that uses thinking**

Our ticket classifier seeds each conversation with example exchanges. A proposal suggested adding sample reasoning as `thinking` blocks, the blocks that carry Claude's reasoning and a signature. The Claude API's rules exclude most of that plan, and each violation returns a 400 `invalid_request_error`.

**No authored thinking.** A thinking block can't be written by hand. One assembled without a signature is rejected with `messages.{i}.content.{j}.thinking.signature: Field required`. The only block to send is the one that arrived in a response.

**No relocation.** Pasting a real block into the example's `user` message fails as well:

```text
messages.{i}.content: thinking blocks may only be in `assistant` messages
```

The block belongs in the assistant message that produced it.

**No tidying.** If we reuse a real assistant turn, it goes back exactly as received, `redacted_thinking` blocks included. Shortening a block, changing the order, or removing one from a run of blocks produces "`thinking` or `redacted_thinking` blocks in the latest assistant message cannot be modified." The word "latest" is misleading here: an early example turn can trigger the error just as the final turn can.

**No cache breakpoint on the thinking.** We cache the examples with prompt caching, where `cache_control` marks a breakpoint. Set on a thinking block, it returns `messages.{i}.content.{j}.thinking.cache_control: Extra inputs are not permitted`. The marker goes on a block further along, and the thinking ahead of that block is cached together with it.

**Decision.** Examples carry no hand-made thinking blocks, and the breakpoint sits on a later block that isn't thinking.